**Q: I'm already signed in to my business software, so surely the simplest thing is for the connector to use my own account or my OAuth session. That's what the build-connector skill would do, right?**

It's the approach the skill advises against. The build-connector skill in Anthropic's Small Business plugin lists using the owner's own username and password, or personal OAuth session, as a mistake, even though that account is the one already at hand. Access tied to your personal login can't be revoked later without locking you out of your own account. Where the platform supports it, the skill tells Claude to create a dedicated integration user, meaning a separate account for the connector, or a scoped token tied to one. That access can then be revoked without touching your login.